**Questions and answers: time and outputs in Anthropic's agent playbook**

These answers reflect the views of Anthropic's forward deployed engineering (FDE) team, as set out in the December 7, 2026 article "How Anthropic's engineers turn ideas into AI agents."

*Is building the agent the slowest part of reaching production?*
Rarely, in the FDE team's experience. The long poles, the items that take the most time, are environment setup, system access, expert availability, scope definition, and sign-off.

*What can a team do to shorten the timeline?*
The FDE team names three practices. Teams check technical readiness before kickoff, name subject matter experts who have time actually allocated, and agree acceptance criteria with the approvers up front.

*What does an enterprise have at the end besides the agent?*
The production agent is just one output, and the FDE team argues that a repeatable process is as valuable. The other outputs are:

- Use case prioritization checkpoints
- MCP servers
- Agent runtime
- Eval suite
- Acceptance criteria framework
- Runbooks
- A team that has been through the loop once and understands the agent build methodology more deeply

*How does the eval suite matter after launch?*
The eval suite is the set of test cases and graders used to score the agent. According to the FDE team, once it is in place, a team can handle a model upgrade as a routine change instead of a project. The upgrade still gets tested, because owners of a live agent should run regression evals on every change, model upgrades included.